AWS is what the Epilepsy Foundation built its foundation on, according to David-Alexandre Jost, its Chief Technology and Innovations Officer. He said the Foundation created an environment there that can comply with HIPAA and other requirements. Within it, the Foundation decides what personal or health information gets shared and what does not, how it is stored, and whether developers or researchers can access it. Asked by Anthropic what lets the Foundation keep expanding what AI touches, Jost said it comes down to this governance.